**Matching your own logs to telemetry**

A site reliability engineer collects OpenTelemetry events from an agent and also writes log lines from callbacks in the TypeScript Agent SDK. She has been pairing the two by timestamp, which fails when prompts arrive close together.

Her callbacks are hooks, functions tied to agent events, and their input has a field that serves as a join key. `prompt_id`, part of `BaseHookInput`, is a UUID identifying the user prompt currently being processed. It matches the `prompt.id` attribute on OpenTelemetry events, so she logs `input.prompt_id` in each hook and joins on that value.

Two conditions apply. The field is absent until the first user input, so her logger must tolerate a missing value. It also requires Claude Code v2.1.196 or later. The SDK version tracks the bundled Claude Code version by patch number, which means Agent SDK v0.3.196 or later.